# Worked example: a delegation plan for a presentation outline

Priya is taking Claude Academy's AI Fluency Framework Foundations course and has reached the Delegation exercise. It asks for a fairly small task from work or personal life, such as an email draft, a presentation outline, or a meeting or event plan. She picks the outline for a team presentation.

She opens a conversation with Claude and adapts the course's example prompt, putting her task in place of `[insert task]`:

```
Hi Claude, I'm preparing how to outline a presentation and want to discuss with you what a delegation plan may look like for figuring out which parts I should delegate to an AI like you vs. not. Can you help me with this?
```

The two then work through the questions that the course suggests. First comes the overall vision and what a good result looks like; Priya wants her team to understand next quarter's priorities. Second, they identify the pieces of work: choosing key messages, ordering the sections and drafting headings. Third, they ask which pieces need human expertise, creativity or judgment. Priya decides that choosing the messages does.

Splitting the pieces up is Task Delegation, the component of Delegation in which work is strategically distributed between humans and AI to use the strengths of each. Her simple plan keeps the key messages with her, shares the ordering, and gives first-draft headings to Claude.

The lesson after "A closer look at Delegation" repeats this on a multi-step project. Priya will select a project that interests her, define her vision, break it into tasks and create a delegation plan, then use that project through the rest of the course to apply all the AI Fluency competencies.